Healthcare's infrastructure was never built for home-based care, even though care at home is becoming the field's center of gravity. That is the view of one founder quoted on Anthropic's Claude healthcare solutions page. His company's answer is AI that runs on Claude: "Powered by Claude, our frontier AI reimagines how care is coordinated, governed, and delivered outside the hospital." The founder is Vijay Kedar, who is also CEO of the company, Tomorrow Health.